**Returning a tool result after Claude thought first**

Claude needs its reasoning to complete a tool round, so the thinking from a turn whose tool call is still open goes back to the Claude API along with that turn. This applies on preserved thinking models like Claude Sonnet 5.6 and Claude Haiku 5.5. Code that trims thinking elsewhere should also avoid keeping one of two consecutive blocks and dropping the other. Thinking blocks that have nothing else separating them within a turn are checked together, which makes them all-or-none.